A contractor has been hired to move a library's catalog out of a SQL database and into MongoDB Atlas. He has tables for books, authors, and loans, and he is unsure how to shape that information in the new system without making structural mistakes.

The MongoDB Atlas (Managed MCP) plugin for Claude has a skill for this, named `mongodb-schema-design`. It covers MongoDB schema design patterns and anti-patterns. Its description lists four occasions for using it: designing data models, reviewing schemas, migrating from SQL, and troubleshooting performance issues caused by schema problems.

The contractor's project is a migration from SQL, so it falls under the third occasion, and shaping the new collections falls under the first. The skill also applies later, if he wants his finished schema reviewed or if the catalog slows down because of a schema problem.